`inference_hooks_circuit_breaker_tripped` is the Activity Feed activity that marks a trip of the Inference hooks circuit breaker, which stops enforcement after sustained failures by a Claude Enterprise organization's AI security server. Each trip yields exactly one such activity. For as long as the breaker stays tripped, Inference hooks write no per-request activities, leaving this entry as the only record in the feed of that period.